The **Compliance API** toggle turns on the Compliance API for Claude Platform on AWS. It sits on the Compliance page of the Claude Console, at platform.claude.com/data-controls/compliance. To use it, your IAM principal needs the `aws-external-anthropic:UpdateComplianceSettings` action on `Resource: "*"`, which the `AnthropicFullAccess` policy includes. The Compliance API must be on before you can read Access Transparency events, the records of someone at Anthropic viewing your data.